**Changing the "Tip:" prefix in Claude Code's spinner**

*Question:* My custom tips look identical to the built-in ones because they all start with "Tip". Can I brand mine differently?

*Answer:* Set `label` inside `spinnerTipsOverride`. It accepts up to 40 characters and defaults to `Tip`, the prefix the built-in tips use. The label appears before tips that come from user settings, the `--settings` flag, and managed settings. Tips from project and local settings always keep `Tip`. The field requires Claude Code v2.1.247 or later. In user settings, this displays `Acme tip: Run /review before opening a PR`:

```json
{
  "spinnerTipsOverride": {
    "label": "Acme tip",
    "tips": ["Run /review before opening a PR"]
  }
}
```